# Design note: an admin screen built on the approval response

This note covers an internal screen that shows the result after an admin approves a member's spend limit increase request through the Claude API. The Approve Spend Limit Increase Request endpoint returns a `spend_limit_increase_request` object, and the screen draws on all of its parts.

**Header.** Show `id`, `actor` (the submitter), `created_at`, `period` and `status`. The status type has three values, `"approved"`, `"denied"` and `"pending"`. Beneath them go `resolution`, `resolved_at` and `resolved_by`. The remaining two fields, `spend_limit` and `spend_summary`, can each be null, so both panels need an empty state.

**Limit in effect.** Take it from `spend_summary`, which is a per-member row of the effective-limit report served by `GET /spend_limits/effective`. When its `amount` is `null`, label it "no limit for this period" and avoid the word "unlimited." Every period is resolved on its own, and a different period may still cap the member.

**Spend so far.** `period_to_date_spend` gives the current period's spend as a decimal string in the minor unit of `currency`. Metered usage isn't rounded to whole cents, so up to three decimal places can appear: `"12050.5"` in USD is $120.505. Store it as a decimal and round only for display. A value of `"0"` is ambiguous, because the field also reads that way when the spend reading is temporarily unavailable, and the screen should say so in a hint.

**Temporary-raise badge.** Show it only when `spend_summary.auto_raise` is non-null. That happens when the row's `source` has type `user`, meaning the member's own per-user limit, and the limit identified by `spend_limit_id` has an automatic raise. Rows sourced from any other scope never get the badge.